After a long session working through cell biology with Claude, a first-year undergraduate wonders whether study material can be produced from his notes and kept for later. The Kuliko AI plugin, a partner listing in the Claude marketplace, names five tools for this among those it provides. For generating and listing material there are `generate_learning_resources` and `list_learning_resources`. For saving material there are `save_flashcards`, `save_notes` and `save_html_artifact`. Kuliko describes the material that its product generates from a learner's own notes as flashcards, quizzes, summaries and mind maps. It also says that study materials stay connected to the user's Kuliko account, so they remain available wherever the user learns. The student gets these tools by adding Kuliko AI to Claude.